**A tool for task-specific prompts, introduced in May 2024**

Users who needed a high-quality prompt fitted to one particular task got a dedicated Anthropic tool for it on May 10, 2024. That tool was the Prompt Generator. One evaluation answer in the Claude Cookbook's retrieval augmented generation (RAG) guide, published July 2, 2024, recorded when it arrived and described its job as helping people create tailored prompts.